An orchard co-op wants an assistant that sorts harvest spreadsheets, and its developer is unsure how many pieces must exist before any work can run. Claude Managed Agents needs three `client.beta` calls in the TypeScript SDK. Two of them create the environment and the agent. The third creates a session, which joins the two through its `agent` and `environment_id` fields. A session needs an agent that already exists, so `agents.create()` always comes first, and in production it belongs in setup.

```typescript
const environment = await client.beta.environments.create({
  name: "harvest-env",
  config: {
    type: "cloud",
    networking: { type: "limited", allow_package_managers: true, allow_mcp_servers: true },
  },
});

const agent = await client.beta.agents.create({
  name: "Harvest Sorter",
  model: "claude-opus-5-6",
  tools: [
    {
      type: "agent_toolset_20260401",
      default_config: { enabled: true, permission_policy: { type: "auto" } },
      configs: [
        { name: "web_fetch", enabled: false },
        { name: "web_search", enabled: false },
      ],
    },
  ],
});

const session = await client.beta.sessions.create({
  agent: { type: "agent", id: agent.id, version: agent.version },
  environment_id: environment.id,
  async_tools: { type: "enabled" },
});
```

The `auto` policy can pause a tool call for approval. Answer `deny` when nobody is watching.